The save keeps failing for the admin of a construction estimate assistant that runs on Claude Models on Google Cloud (Anthropic managed). She picked the company's Cloud Storage bucket in one place and left the other storage choice empty.

In the Claude Console, a bucket for Enterprise Frontier Safeguards (EFS, in beta) is chosen on the workspace's Data retention page:

1. Select the **Enterprise Frontier Safeguards** card.
2. Select the bucket under **Sealed Safety Data storage**.
3. Save the workspace.

Her platform adds a requirement. On Claude Models on Google Cloud (Anthropic managed), the save fails unless a bucket is also selected under **Safety Case and Transcript storage**, which holds Transcripts and Safety Cases that her team can read. The same bucket works there. If the page doesn't show that setting, she should contact her Anthropic account team before saving.